If one API key uploads a file for use with Claude, a different key with access to the same workspace can reach that file too. No boundary exists at the level of a session, a conversation, or an individual end user. This behavior is the workspace-scoped access model of the Claude Files API.